# A pairing session: market research summaries as JSON

Two developers were sketching a tool that has Claude Opus 5.6 research a company and return a record. They planned to use JSON outputs on the Claude API, meaning a schema passed in `output_config.format`, and to stream the result.

"I'd enable citations too, so that each claim points to its passage," the first said.

"That pair fails with a 400 error," her colleague replied. "Citations interleave citation blocks with the text, and that conflicts with strict JSON schema constraints. JSON outputs and citations are incompatible."

"What about web search, then?"

"The request goes through. Web search with `output_config.format` succeeds, but the JSON has no citations in it. Also, web search is a server tool, so we read the JSON from the last `text` block. An earlier block can hold text that Claude wrote around the tool call. The Python and TypeScript parse helpers read the first block, so `client.messages.create()` is the call for such requests."

She pointed at an old draft that began Claude's reply with `{`. "We used to prefill the response like this."

"Drop it. Message prefilling isn't possible in a request that uses JSON outputs."

"And once the stream finishes, we write the record to the database?"

"After one check. The `message_delta` event holds the stop reason, and we look at it before using the output. A refusal or the token limit can end the response early."